A mobile developer has a script that Claude Code runs around its tool calls, and the script takes about three minutes. Separately, she suspects that one of her saved allow-or-deny entries never takes effect.

Claude Code 2.1.3 changed the tool hook execution timeout from 60 seconds to 10 minutes. Her three-minute hook would have exceeded the old limit of 60 seconds, and it fits within the new limit of 10 minutes.

For the second worry, 2.1.3 added detection of unreachable permission rules. Warnings appear in two places: in the `/doctor` command and after saving rules. Each warning includes the source of the rule and actionable fix guidance. She can run `/doctor` to see whether the rule she suspects is flagged, where it comes from, and how to fix it.